At a museum, the audio guide team picked its own Amazon S3 bucket for a Claude workspace, saved, and handed over to a colleague who asks how to tell that it stuck.

The bucket is customer-owned storage under Enterprise Frontier Safeguards (EFS, in beta), and the Claude Console has a field to look at. On the **Workspaces** page, open the workspace's side panel. The save worked if **Case review by** reads **My organization**. Saving turns Anthropic Human Review off, which can take up to 2 hours.

Any other value calls for a second try: open the workspace on the **Data retention** page and click **Save** again, even though nothing has changed. If that isn't possible, or **Case review by** still doesn't read **My organization**, the team contacts its Anthropic account team before sending real visitor traffic.